One dependency line is enough to reach both the core APIs and the OkHttp-based clients of the Anthropic Java SDK:

```kotlin
implementation("com.anthropic:anthropic-java:3.27.0")
```

This works because `anthropic-java` adds no logic and passes along the APIs of the two artifacts it depends on. One of them is `anthropic-java-core`. The other, which supplies `AnthropicOkHttpClient` and `AnthropicOkHttpClientAsync` and carries the OkHttp dependency, is `anthropic-java-client-okhttp`.